Months ago, a colleague at a landscape-design studio connected claude.ai to the studio's plant-database server. A developer now wants to adjust the configuration and can't tell whether the connection belongs to the early version of the product or the current one.

The tunnel's page in claude.ai answers this. An MCP tunnel in Claude Enterprise is a research preview tunnel when any one of these signs is present:

* A **Beta** badge appears.
* The page shows **Beta token**.
* There is no **Connect tokens** section.

The studio's page carries no badge, but it also has no **Connect tokens** section, and that alone identifies a research preview tunnel. Such tunnels have their own procedure, called Upgrading from research preview. The developer reads it first, before working on the tunnel stack's proxy settings or Helm chart values.